There is no need to cancel Claude Pro or Max by hand, or to forfeit the rest of a paid billing period, when the account's organization is converted directly into a Team organization. Cancellation is automatic, and the unused time is refunded on a prorated basis. Most refunds arrive right away, but a wait of a few days after the Team payment clears is possible. Both effects belong to the in-place upgrade to the Team plan.